An Admin API key holding only `read:org_audit` or `read:compliance_org_data` is not enough to check an uploaded plugin marketplace `.zip`. The key needs one of the two plugin scopes, and either one works: `read:plugins` or `write:plugins`. A Claude Enterprise administrator preparing credentials for this check should confirm the scope before calling the Plugins API endpoint in question, Validate Plugin Marketplace Archive.